A Google Cloud project has both an ID and a number, and linking it to an Anthropic organization calls for the project ID. The other clouds have their own formats: twelve digits for an AWS account ID, and for Microsoft Azure a directory (tenant) ID alongside the subscription ID. You type these in after clicking **Link account** on the Verification Portal's linked accounts page, https://portal.anthropic.com/linked-accounts.